Workload Identity Federation (WIF) is a way for a GitHub Actions workflow to authenticate to the Claude API using short-lived credentials. Every workflow run can ask GitHub's hosted issuer, `https://token.actions.githubusercontent.com`, for a signed identity token. The workflow exchanges that GitHub token for a short-lived Anthropic access token, and its CI jobs present the access token when they call the Claude API.